**Validating `InputResponses` in MCP Multi Round-Trip Requests**

`InputResponses` is the object in which a Model Context Protocol (MCP) client supplies the input that a server asked for, sent when the client retries its original request under the Multi Round-Trip Requests (MRTR) pattern. In MCP specification version 2026-07-28, which introduced MRTR, a server receiving that retry SHOULD run two checks. It SHOULD confirm that the client's data is a valid `InputResponses` object, and it SHOULD confirm that the information inside the object can be parsed correctly.